"Card not rendering" is the entry under Message Rendering Issues in the error-codes reference of the Zoom plugin's team-chat skill. The Zoom plugin is a partner-built Claude plugin in the anthropics/knowledge-work-plugins repository. For a message card that does not render, the reference lists two common causes: an invalid JSON payload and unsupported component types.